At a video-rendering service, agent-written scripts run on a self-hosted worker whose cloud credentials they can use, and the team can't change that setup yet. Deleting a customer's project is supposed to wait for the customer's click.

Their TypeScript client follows the Claude Managed Agents reference custom tool loop (`@anthropic-ai/sdk` 1.19.0 or later), which takes the first processed `user.tool_confirmation` as the decision regardless of sender. A script able to use an API key, a Claude API access token or the worker's cloud credentials can approve its own call that way.

When those credentials can't be kept away from scripts, the client needs its own record. It saves the user's answer first and sends the `user.tool_confirmation` afterward. For an `ask` call, meaning one whose `evaluated_permission` is `"ask"` and which waits for approval, the client runs the tool only if that saved record allows it.